**Q: We picked "Your own server certificate" for our Claude Enterprise MCP tunnel. Will the stack still swap in a fresh cert when ours gets close to expiring?**

It won't. The daily renewal belongs to the setup token and "Your own CA" options, so skip the renewal check. With your own server certificate, you set the expiry dates of both the certificate and the certificate authority (CA) behind it, and both tasks fall to you:

* Renew the server certificate before its date.
* Replace its CA before that CA's date.

Every `kubectl apply` install uses this option, so the same duties apply there. The 30-day warning on the tunnel's page in claude.ai never covers the server certificate, which makes your own reminder necessary.